**We call Claude with an API key today and may want it on Google Cloud later. What migration paths exist?**

If your requests go to `api.anthropic.com` with an API key, you are currently on neither Google Cloud offering. Those calls can be moved to Claude Models on Google Cloud (Anthropic managed), by following the steps for moving from an existing Anthropic organization.

Between the two Google Cloud offerings, you can move in either direction:

- from Claude Models on Google Cloud (Google managed) to the Anthropic managed offering
- from Claude Models on Google Cloud (Anthropic managed) to the Google managed offering

The steps are organized by destination, so follow the set for the offering you're moving to. Both offerings authenticate with Google Cloud credentials, and each needs access granted through its own IAM roles.